A developer at a recruiting-software company is onboarding a staffing firm that will apply to Anthropic itself. The firm has no record on Claude Platform yet, and the developer needs to know what to create.

In the Enterprise Frontier Safeguards (EFS) flow for customers who apply to Anthropic, the first step is to create a user profile, the record representing that customer, if none exists. Its access type is set to `application`. The spelling depends on the tool:

| Tool | Name |
| --- | --- |
| API field | `access_type` |
| Java, PHP SDKs | `accessType` |
| C#, Go SDKs | `AccessType` |
| CLI | `--access-type` |

One question changes the count. If the staffing firm serves Claude to its own customers, the recruiting company uses two user profiles for it.